A preschool program director has a short gap between morning drop-off and a parent meeting. She is weighing whether to lead AI training for her staff and wants a quick look at what it would involve.

The introductory lesson of AI Fluency for pK-12 Train the Trainer on Claude Academy fits that gap, with an estimated time of about 5 minutes. It sets her up to facilitate by covering three things: how the Train the Trainer kit connects to the main course, AI Fluency for pK-12 Educators; why educator voice belongs at the center of AI decisions; and what is in the kit and how to use it to run her own session. The lesson also points anyone who has not taken the main course back to it first. The following lesson is titled Train the trainer kit.